**Getting GitHub repositories ready for continuous security scans**

Tom, an IT administrator, has been told to let Claude look for vulnerabilities in the company's GitHub code. He isn't sure whether the access is his job or the developers'.

For Claude Security, a beta capability in Claude.ai for Claude Enterprise accounts, it's both.

Tom's part as administrator:

1. Install the Claude GitHub App and grant it access to the repositories to be scanned. On a GitHub organization, an owner of that organization may have to approve the installation.
2. Turn on the GitHub connector in Organization settings > Connectors.

The app is the same one that Claude Code in the cloud uses, so Tom should check whether it's already installed and whether it covers the right repositories.

The developers' part: each person who uses Claude Security connects their own GitHub account to Claude.